**Can I leave ANTHROPIC_API_KEY set while using an admin token?**

*My shell always exports `ANTHROPIC_API_KEY`. For the EFS bucket calls I added `ANTHROPIC_AUTH_TOKEN` too, expecting the Python SDK to prefer the token. Does it?*

No, the API key wins. With both variables set, the Python SDK sends the API key, and so do the `ant` CLI and the other SDKs, including TypeScript, C#, and Go. Admin API requests for customer-owned storage in Enterprise Frontier Safeguards (EFS, beta) need an access token with the `org:admin` scope. Put that token in `ANTHROPIC_AUTH_TOKEN` and remove the key from the environment:

```bash
export ANTHROPIC_AUTH_TOKEN="<your org:admin access token>"
unset ANTHROPIC_API_KEY
```

The token must belong to an account with the admin role.